# Runbook: Claude Fable 5.1 is unavailable mid-conversation

Use this when a service on Claude Platform must hand live conversations to another model and it replays earlier `thinking` blocks (preserved thinking).

**1. Expect lost reasoning, not failed calls.** Claude Opus 5 and Claude Fable 5 cannot read Claude Fable 5.1's blocks. As of 2026-09-03 that yields no 400 under `prefix_mismatch_behavior` `"error"` or `"drop_block"`. Do not search for a diagnosis header, because only the prefix check (the test for edited history) returns one. With the beta header on, each omitted block is listed as a `thinking_dropped` entry with reason `model_binding_mismatch`.

**2. Treat Claude Opus 5.5 as a downgrade too.** It reads no Claude Fable or Claude Mythos blocks, so the result is the same drops and a 200 in both modes. It is a peer of Claude Fable 5.1 in one respect: it runs the same prefix check under the same rules, so edits to its turns are caught.

**3. Pick the stand-in with the return in mind.** Claude Fable 5.1 and Claude Mythos 5.1 read Claude Opus 5.5's blocks but not Claude Sonnet 5.5's. Claude Fable 5.2, Claude Mythos 5.2, Claude Opus 5.6 and Claude Sonnet 5.6 read both. These rules hold on every platform that offers both models.

**4. Leave stored history alone.** The API never alters your `messages` array, so dropped blocks remain in it. Do not delete them.

**5. Switch back.** After an older model's turn, Claude Fable 5.1 reads all the blocks again if the history is intact. Observed through four turns, the chain of Claude Fable 5.1 blocks was unaffected by another model's turn in the middle.